**Worked example: finding a former member's Plugin**

A team in a Claude Enterprise organization relied on a code review Plugin that a colleague kept in a personal plugin marketplace. The colleague has since been removed from the organization, and an administrator wants to find the Plugin and get its files. The tool is the Claude API's List Plugins endpoint, part of the Plugins API, which Claude Platform (Claude Console) organizations and organizations with HIPAA readiness enabled cannot use.

The plain request lists Plugins from organization and personal marketplaces together:

```bash
curl https://api.anthropic.com/v1/organizations/plugins \
    -H 'anthropic-version: 2026-10-21' \
    -H "Authorization: Bearer $ANTHROPIC_API_KEY"
```

Adding `owner_type=user` would keep only Plugins in members' personal marketplaces, while `owner_type=organization` would keep only those in the organization's marketplaces. The administrator knows whose Plugin it was, so `owner_user_id` is more precise. It takes an ID prefixed `user_`, returns only Plugins in that member's personal plugin marketplaces, and accepts the ID of a removed member:

```bash
curl "https://api.anthropic.com/v1/organizations/plugins?owner_user_id=user_01WxYzAbCdEfGhJkMnPqRsTu" \
    -H 'anthropic-version: 2026-10-21' \
    -H "Authorization: Bearer $ANTHROPIC_API_KEY"
```

Since personal Plugins are listed in as much detail as the organization's own, the administrator can identify the right one from fields of the Plugin object such as `name`, `display_name`, `description` and `components`, then note its `plugin_`-prefixed `id` along with `latest_version_id` and `served_version_id`.

List Plugins describes the Plugin, and the version archive endpoint is where its files are downloaded. The administrator should know that such downloads can be recorded on the Compliance API activity feed.